**Updating the `mcp-tunnel-token` Secret after a Console rotation**

`mcp-tunnel-token` is the Kubernetes Secret holding the tunnel token when Anthropic's MCP tunnel Helm chart runs without programmatic access (`setup.enabled: false`). To rotate, click **Rotate token** on the tunnel detail page in the Claude Console, write the new value into this Secret and restart the Deployment. The click invalidates the current token immediately. Until the Secret is updated and the rollout completes, a pod that restarts with the old token (eviction, node drain, OOM) cannot reconnect. MCP tunnels on Claude Platform are in research preview.

```bash
kubectl -n mcp-tunnel create secret generic mcp-tunnel-token \
  --from-literal=tunnel-token='eyJ...' --dry-run=client -o yaml | kubectl apply -f -
kubectl -n mcp-tunnel rollout restart deploy/mcp-tunnel
```